**`wslInheritsWindowsSettings` and CI runners in a gateway rollout**

`wslInheritsWindowsSettings` controls whether Claude Code in WSL on a managed Windows machine reads the Windows managed settings. It does so only when the setting is `true`, so an LLM gateway configuration placed in the Windows managed settings reaches WSL only under that condition. CI runners are another environment that needs separate handling in the rollout: both `ANTHROPIC_BASE_URL`, which holds the gateway address, and the gateway credential have to be set in the runner's environment.